Priya administers her company's organization on the Claude platform. A colleague built a Plugin and has been handing out access to it for months, and Priya wants to know who received access, starting with the latest recipients.

The Claude API answers this with the List Plugin Shares endpoint:

```
GET /v1/organizations/plugins/{plugin_id}/shares
```

She replaces `{plugin_id}` in the path with the ID of her colleague's Plugin. The endpoint applies to member-owned Plugins, meaning Plugins whose owner is a member of the organization, and it lists the shares that the owner has given. Results come back most recently granted first, so the newest grants are at the top and Priya does not have to reorder the list to see what changed lately.